Chunks are the pieces into which the Claude API divides document contents when citations are enabled, and they define the minimum granularity of a citation. The division takes place after you supply the documents and before Claude responds. Sentence chunks, used for plain text and PDFs, give Claude a range of options: it can cite a single sentence, or chain several consecutive sentences together to cite a paragraph or an even longer passage.